The homepage of a Sign in with Claude app (beta) has to meet three conditions before the app is published. It must be set, either on the **Appearance** tab in the Claude Console or in the **Prove your domain** step of the app's checklist. It must sit on a domain that is your own; the shared domain of a hosting service is not accepted. Finally, you need the ability to edit that domain's DNS records, a requirement that drops away if your organization has proven the domain already.